Five phases take an empty investment banking pitch deck template to a finished file. First the source data is extracted and validated, and second the content is mapped to the template's sections. In the third phase the slides are populated with proper formatting. The fourth is a loop of validating, fixing and repeating until the deck is clean, and the fifth is a final verification. Anthropic's pitch-deck skill, in the anthropics/financial-services repository, names this sequence the Template Population Workflow.